**A worker keeps talking after you told Claude the outcome**

A data import ran in the background for an agent on the Claude Messages API. Your application reported the outcome to Claude, and a few seconds later the worker emitted one more summary line. That line gets discarded: no further result goes out for the call. The reason lies in how async tools define the end of a call. The outcome you reported was the call's final result, and nothing is sent for a call after that block.